**Two kinds of secrets in a Managed Agents application (Claude PHP SDK)**

A PHP application built on Claude Managed Agents (beta) may deal with secrets in two directions. In one, the agent authenticates to an outside MCP server. In the other, the application checks that an incoming webhook is correctly signed. The mechanisms are separate.

**Outbound: MCP credentials live in a vault.** The agent's `mcpServers:` list declares each server by name and URL only, and an MCP toolset in `tools:` names that server. Credentials for the server's URL are stored in a vault, and the session brings the vault in:

```php
use Anthropic\Beta\Sessions\BetaManagedAgentsAgentParams;

$session = $client->beta->sessions->create(
    agent: BetaManagedAgentsAgentParams::with(
        id: $agent->id,
        version: $agent->version,
    ),
    environmentID: $environment->id,
    asyncTools: ['type' => 'enabled'],
    vaultIDs: [$vault->id],
);
```

Here the agent is identified by ID and version together. The `::with()` call is written for SDK 1.0.0+, since earlier versions need a `type:` argument on most such calls.

**Inbound: webhooks are checked against a signing key.** The relevant secret is `ANTHROPIC_WEBHOOK_SIGNING_KEY`. The handler passes the raw request body first and the request headers second:

```php
use Anthropic\Core\Exceptions\WebhookException;

try {
    $event = $client->beta->webhooks->unwrap(
        file_get_contents('php://input'),
        getallheaders(),
    );
} catch (WebhookException $e) {
    http_response_code(400);
    exit;
}
```

`unwrap()` has two outcomes. It verifies the signature and returns the typed event, or it throws `Anthropic\Core\Exceptions\WebhookException`. The 400 status above is this example's own choice of response.

| Secret | Where it is kept | Where it is used |
|---|---|---|
| MCP server credential | A vault | `vaultIDs:` on `sessions->create()` |
| Webhook signing key | `ANTHROPIC_WEBHOOK_SIGNING_KEY` | `webhooks->unwrap()` |